The Video SDK iOS 5-Minute Preflight Runbook is the file `skills/video-sdk/ios/RUNBOOK.md` in the partner-built Zoom plugin, a Claude plugin kept in Anthropic's knowledge-work-plugins GitHub repository. It is a checklist to work through before deep debugging of a Zoom Video SDK integration on iOS. The runbook describes itself as an operational convention that is recommended, not a required skill file. The entrypoint of the skill it belongs to is `SKILL.md`.